A traffic dashboard at a pet-sitting marketplace sorts Claude calls with a home-made rule: `X-Api-Key` means an API key, and `Authorization` means an auth token. After the SDK upgrades, every call lands in the token column.

On API version `2026-10-21`, both credentials use the same header. A key from `ANTHROPIC_API_KEY` or from the client's key option travels as `Authorization: Bearer <key>`, the header the auth token option already uses. That option is `auth_token` in Python, `auth_token:` in Ruby, `AuthToken` in C#, and `authToken` in TypeScript, Java and PHP.

In Go, the affected key option is `option.WithAPIKey`. Java has several affected sources: the `anthropic.apiKey` system property and `apiKey` on the `AnthropicOkHttpClient`, `AnthropicOkHttpClientAsync` and `AnthropicBackend` builders. The header name no longer tells the two credentials apart, so the dashboard rule needs replacing. Foundry clients still send their key in `X-Api-Key`.